Retrieve a Telemetry Destination, a beta organization endpoint, is called on the Claude API directly at `api.anthropic.com`. The curl request below reads the OpenTelemetry destination whose `tdst_...` ID is stored in `$DESTINATION_ID`. It sets `anthropic-version` to `2026-10-21` and sends the API key as a bearer token in the `Authorization` header.

```bash
curl https://api.anthropic.com/v1/organizations/telemetry_destinations/$DESTINATION_ID \
    -H 'anthropic-version: 2026-10-21' \
    -H "Authorization: Bearer $ANTHROPIC_API_KEY"
```